To question Claude about the changes in a particular file, you can have Claude Code include that file's diff with the next prompt you send. Open the diff panel with `/diff` (fullscreen rendering, v2.1.287 or later), use the `Current` working-tree view, and look above the file's diff, to the right of its name. Choosing a second file swaps its diff in for the first one. The control to click is the `ask` button, and its label stays `asked ✓` until the prompt goes out.